Claude Science doesn't have to be turned on in a HIPAA organization (one with HIPAA compliance enabled) for members to add their work from the standalone Claude Science app to Claude. The standalone desktop app has closed, and members can add their work from it until March 31, 2027. Claude Science in Claude is in beta, is not HIPAA eligible, and isn't covered under the organization's Business Associate Agreement.